**Don't send "continue" to a paused response**

A Claude API response stops with `pause_turn` while a server tool is still waiting to run, and the application appends a user message saying "continue." The follow-up is rejected. The final message of that request has to be the paused response itself, in the `assistant` role, so the user message must go. Assuming the error text doesn't point to a missing tool definition, this mistake is what produces `was found without a corresponding ... block`.